**Why valid tokens can come back inactive from introspection**

When an authorization server reports a token as inactive even though the token is valid, the cause may be a permissions gap on the side of the Model Context Protocol (MCP) server that asked. An authorization server might give that answer, rather than an error, to a caller that lacks permission to introspect the token. Calling the RFC 7662 token introspection endpoint requires the MCP server to have its own credentials at the authorization server, allowed to introspect the tokens issued for it.